A team that has no earlier AI impact assessment to share during setup of Anthropic's AI Governance plugin gets a baseline outline, marked "Baseline structure. Update after completing first assessment." A team that does supply one gets a numbered outline drawn from that seed document. In both cases the plugin also notes the trigger for an assessment, its format, its depth and who approves it. The `ai-governance-legal` practice profile template gathers these under the heading "Impact assessment house style".